**`ThinkingEvent` and `SignatureEvent` in the Anthropic Ruby SDK**

`Anthropic::Streaming::ThinkingEvent` is one of the event types that the Anthropic Ruby SDK yields from a `MessageStream`, the enumerable returned by `client.messages.stream`. It has two accessors: `event.thinking` is a String, and `event.snapshot` holds the thinking accumulated so far. A separate class, `Anthropic::Streaming::SignatureEvent`, exposes `event.signature`, which is the signature taken from a `signature_delta` event.

```ruby
stream.each do |event|
  case event
  when Anthropic::Streaming::ThinkingEvent
    event.thinking  # String
    event.snapshot  # The accumulated thinking so far
  when Anthropic::Streaming::SignatureEvent
    event.signature # Signature from a signature_delta event
  end
end
```